To stream a response and still get a parsed structured result in v1 of the Anthropic Python SDK, use the streaming helper rather than `parse()`. Passing `stream=True` to `parse()` crashed in `0.x`, and v1 no longer accepts the argument. The helper takes a class through `output_format=`, and the parsed object is on the final message as `parsed_output`. That helper is `client.messages.stream()`.

```python
# Before (0.x, would crash)
client.messages.parse(..., output_format=Order, stream=True)

# After (v1)
with client.messages.stream(..., output_format=Order) as stream:
    order = stream.get_final_message().parsed_output
```